**Does the Zoom plugin for Claude have any sample code for transcribing audio from Node?**

Yes. The Zoom plugin, which sits in the partner-built part of Anthropic's knowledge-work-plugins GitHub repository, has a scribe skill containing a file titled "Fast Mode Node Example". It is a minimal Node.js backend proxy for synchronous transcription: your server takes a request, passes it to Zoom Scribe, and returns the result in the same call. Three packages do the work. `express` runs the server, `multer` handles file uploads, and `jsrsasign` signs the authentication token. The imports are:

```js
import express from 'express';
import multer from 'multer';
import { KJUR } from 'jsrsasign';
```